**I removed the `setup` service because we issue our own server certificate. Where does the forward proxy line go now in our Claude Enterprise MCP tunnel `docker-compose.yaml`?**

Only under `tunnel-client`. That service already has an `environment` key, so add the line there:

```yaml
  tunnel-client:
    environment:
      TUNNEL_ID: ${TUNNEL_ID:?}
      HTTPS_PROXY: http://proxy.example.corp:3128
```

Replace the example address with your forward proxy's, and keep the `http://` prefix. Skipping `setup` is correct when you deleted that service to use your own server certificate.

Deployments that still have `setup` need the line in both services. The reference `setup` service has no `environment` key, so one has to be added:

```yaml
  setup:
    environment:
      HTTPS_PROXY: http://proxy.example.corp:3128
```